**Credential editors can reach every proxy-held secret**

Permission to edit an organization's saved credentials carries a further power when Claude Code's self-hosted Agent Proxy is in use. An editor can point any `secret:<id>` reference at any entry, which lets that secret go out, in a bearer header for instance, to all hosts the entry lists under `allowed_hosts`. Nothing records an entry's kind of secret. If some credential editor shouldn't be trusted with a secret, leave it out of the proxy's secrets file.